**Choosing how far a Claude Console key reaches**

Two needs lead to two settings. If a tool only ever calls one workspace, its personal or service account key can be limited to that single workspace. If the tool must call admin endpoints, or must work across every workspace in which its account is a member and can use the API, the key needs organization scope. Both scopes arrived with these key types on August 27, 2026.